**Our BAA coverage hinges on a Legacy ZDR workspace. Do we have to migrate those PHI workloads in order to adopt Enterprise Frontier Safeguards?**

They stay where they are. When your Business Associate Agreement (BAA) coverage relies on Legacy Zero Data Retention (ZDR), workloads with protected health information (PHI) keep running in your Legacy ZDR workspace. That workspace must sit in an organization without the no-PHI record, which is the record Anthropic keeps after you confirm in the Verification Portal that an organization doesn't process PHI.

What needs a new home is Enterprise Frontier Safeguards (EFS), in beta on Claude Platform: run it in a new organization. Contact your Anthropic account team about that new organization before you accept the EFS terms.